**"Get help" in the Claude Console**

"Get help" is the Claude Console option that lets Claude API users contact Anthropic's Support team. Reaching it takes two clicks inside a Claude Console account:

1. Click your initials in the lower left corner.
2. Select "Get help."

The message icon in the bottom right of the Claude Help Center serves the same purpose.